**Q: Aren't extensions and local MCP servers off in Claude Desktop until an admin turns them on?**

The policy defaults go the other way. Three Boolean keys cover this area, and all of them default to true:

- `isDesktopExtensionEnabled` enables or disables extensions.
- `isDesktopExtensionDirectoryEnabled` enables extension directory access.
- `isLocalDevMcpEnabled` enables local MCP servers.

Team and Enterprise administrators can set them as system policies, and on the Enterprise plan they are also available in Organization settings (beta, Claude Desktop 4.29.0 or later). This Windows command turns local MCP servers off machine-wide:

```powershell
Set-ItemProperty -Path "HKLM:\SOFTWARE\Policies\Claude" -Name "isLocalDevMcpEnabled" -Value 0 -Type DWord
```

If you plan to use the in-app allowlist, don't set the two extension keys to "false", because machine-level policy overrides the allowlist.